# Briefing for a budget owner: forecasting spend after a Claude model change

A forecast for a Claude API workload needs more than a new price per token. Three inputs deserve a line in the spreadsheet.

**Cache prices.** Prompt caching bills a stored request prefix once as a write and afterward as cheaper reads. The 1-hour write is dearer than the 5-minute write, and read prices vary by model. List prices in USD per million tokens:

| Model | Input | 5-minute write | 1-hour write | Cache read | Output |
| --- | --- | --- | --- | --- | --- |
| Claude Opus 5.5 | $4 | $5 | $8 | $0.20 | $20 |
| Claude Sonnet 5.5 | $2 | $2.50 | $4 | $0.10 | $10 |

**Effort.** Effort is a setting that exchanges cost for intelligence, and its default is not shared. Left unset, Claude Sonnet 5.5 runs at `high` and Claude Opus 5.5 at `medium`. Ask which level a trial run used.

**The inherited system prompt.** Instructions written for an older model can add spend and buy nothing. Anthropic ran 44 support tickets through prompts carrying patterns common for Claude Opus 4.8. On Claude Opus 5, each ticket cost 36% more than on Claude Opus 4.8, and accuracy did not move. A prompt audit, which strips out those leftover patterns, then lowered Claude Opus 5's cost by 14%, from about 3.43 to 2.93 US cents a ticket.

The move from Claude Sonnet 4.6 to Claude Sonnet 5 also saved 14% per ticket after the audit. Do not book a quality gain for both, though. Claude Opus 5 went from 92% to 97% of tickets resolved correctly (95% confidence interval of 3 to 8 points), while the Sonnet accuracy differences stayed within noise.